For a richer workflow, a team that uses tools like HubSpot, Klaviyo, Amplitude, Ahrefs, Canva, Figma or Slack can link them to Claude's plugin for content, campaigns and performance analysis. The connection is made via MCP (Model Context Protocol). These seven tools are given as examples in the claude.com marketplace listing for the plugin, which is named Marketing.